**Claude's investment memo gives a price target. Can I see the math behind it and stress-test the assumptions?**

You can get both by continuing the conversation. Ask Claude to show the valuation step by step. For a discounted cash flow (DCF) valuation, that means the revenue assumptions, margin projections, discount rate and terminal value. Then request a sensitivity table, which shows how the target price moves when inputs differ from the base case. For example:

> Show me the DCF math step by step, then create a sensitivity table for the target price if growth rates or margins differ from base case by 5 percentage points.

These calculations and assumptions add support for the price target. The connector-based memo workflow uses capabilities available to Claude Enterprise customers, and data connectors may require provider subscriptions or licenses.